**Zero artifacts before 2026-08-17**

A Claude Enterprise activity report shows 0 artifacts created in Claude Code and Cowork sessions for any day before 2026-08-17, because counting begins on that date. From then on, each artifact is recorded a single time, on the day of its first save by a session. Daily values therefore never overlap, and a date-range total requested with `starting_date` is exact. `GET /v1/organizations/analytics/users` exposes the numbers, to keys with `read:analytics`, as `claude_code_metrics.core_metrics.artifacts_created_count` and `cowork_metrics.artifacts_created_count`.